When two of your marketplaces offer a Claude Code plugin under the same name, the bare name doesn't say which one you mean. Adding the marketplace after an `@` sign settles it, as in `formatter@my-marketplace`. This `name@marketplace` spelling is the qualified form of the `<plugin>` argument to `claude plugin` subcommands, and the plain `name` is the other accepted form. For `claude plugin configure` and `claude plugin restore-set-aside`, a bare name is not accepted, so the qualified form is required.